Seven platforms offer fine-grained tool streaming, each through the Messages API: the Claude API, Amazon Bedrock, Amazon Bedrock (bedrock-runtime), Claude Platform on AWS, Claude Models on Google Cloud (Anthropic managed), Claude Models on Google Cloud (Google managed), and Microsoft Foundry. On each one the feature streams a tool's input while Claude writes it, without the server first buffering the value or checking that it is valid JSON. All models are supported, and the client has to handle input that fails to parse.